**Getting a count that can be checked**

Devon audits code quality for a logistics company. He has been told that a ported application has "a few dozen" deferred items, and he wants a number that he can verify.

The post-parity burndown prompt in Anthropic's Claude Code Migration Kit, `prompts/06-post-parity.md`, asks for that kind of evidence. It tells Claude to use a workflow and to collect every `BUG(port)`, `TODO(port)` and `PERF(port)` marker from the target tree, which is filled in through the `[target tree]` placeholder. The collection method is specified: "mechanical grep, not memory".

The report opens with the count for each marker, and the prompt calls these counts a receipt. The receipt is the grep output itself. A narrated total, such as a sentence stating how many markers were found, does not satisfy the prompt. Devon can expect the search results at the top of the report.